**My team already opens eval runs in a viewer we like. Am I still supposed to hand-write extra HTML pages next to the hillclimb `report.html`?**

No, keep using your viewer. Writing a page by hand is justified in two situations: a guide tells you to make one, or someone asks for content that `report.html` doesn't show. With the lite report, that means things such as a chart, the diff displayed on the page, or a dashboard. When a preferred viewer already exists, use it instead of building something new. If you do build a page, limit it to what was requested and link to `report.html` for everything else. The builder's `report.html` remains the deliverable either way.